**Where `reg-feed-watcher` reads its configuration**

`reg-feed-watcher`, the feed-checking skill in the regulatory-legal plugin of anthropics/claude-for-legal, tells Claude to load its context from one file:

```
~/.claude/plugins/config/claude-for-legal/regulatory-legal/CLAUDE.md
```

From it Claude is to take the watchlist of regulators the user follows, the materiality threshold used to filter items, the feed configuration, and the digest output path if one has been set.